Hannah runs developer tooling for a small agency. Her script answers questions that an MCP server raises in Claude Code, and she added a friendly note to its JSON so teammates would know a question had been handled for them. Nobody ever sees the note.

Her script is an Elicitation hook, which Claude Code runs when an MCP server requests user input mid-task. Claude Code discards three fields from this hook's JSON output: `reason`, `systemMessage`, and `continue`. That holds whichever `action` the hook returns, whether `accept`, `decline`, or `cancel`, so switching actions will not make the note appear.

Hannah can remove those fields and keep the part that carries the answer, the `hookSpecificOutput` object, printed with exit code 0:

```json
{
  "hookSpecificOutput": {
    "hookEventName": "Elicitation",
    "action": "decline"
  }
}
```